Session history in self-hosted Claude Managed Agents can end up holding an MCP access token. This happens when an MCP server writes the token into one of its answers, for example a tool result, and the Managed Agents server that you run leaves it in place, since it doesn't always remove such tokens. Once recorded in the history, the token goes to your inference provider (the service that answers model calls), to workers, to your database and to the database's backups. Every person who can read the session can also see it.